An education system can act as a filtration mechanism, or it can offer differentiated pathways shaped by each child's interests and background knowledge. One proposal for moving from the first to the second is to ask children what they know in place of questioning them on the curriculum. That argument, together with the claim "Before AI, this was not possible," came from Madhav Chavan. He co-founded Pratham, the education nonprofit founded in India, and his remarks appeared in the customer story that Anthropic published about the organization.